Whether you reach Claude through the Claude API or through Claude Platform on AWS, running agent sessions with Managed Agents means using a beta feature, since neither platform lists it at any other status. The value that identifies this beta ends in the date 2026-04-01. Written in full, the Claude Managed Agents beta header is `managed-agents-2026-04-01`.